**Subtext: Session Replay with an Agent as the Reader**

Session replay is the recording of a user's session in an application so that it can be examined later. Traditionally a person watched the recording. Subtext, a connector listed among the plugins in the Claude marketplace at claude.com/marketplace/plugins/subtext-connector, is session replay built for AI agents instead of humans. Once it is connected, Claude agents can open real production sessions and investigate them directly. Nobody has to scrub a timeline or sit through a video.

An investigation begins with a link. According to its marketplace listing, Subtext is used by handing an agent a Subtext session link from a place where the agent already looks: a Sentry issue, a Linear ticket, a support thread or a PR (pull request).

The listing then describes the agent's work as a search for the root cause. The agent jumps to the right moment in the session and inspects screenshots and accessibility trees. It diffs DOM state, meaning that it compares the structure of the page at different points, and it reads console and network activity. At the end it either files the fix or passes its finding to a person. In the listing's words, "You review the answer, not the replay."

The material that the agent examines is captured by Fullstory, whose capture the listing calls best-in-class. That capture includes Fullcapture behavior, pixel-perfect screenshots on demand, DOM diffs, and windowed console and network context. Subtext's documentation is hosted on a Fullstory domain, at https://subtext.fullstory.com/docs/introduction.